**Questions and answers: finding information about matters in the litigation-legal plugin**

*How does a user of Anthropic's litigation-legal plugin see all matters at once?*
With matter workspaces enabled, the command is `/litigation-legal:matter-workspace list`. It enumerates the `matters/*/matter.md` files and prints a table showing each matter's status, with the active matter marked.

*Is there a command that reports on a single matter?*
Yes, and it is separate from `/litigation-legal:matter-workspace`. Running `/litigation-legal:matter-briefing [slug]`, where the slug is the matter's short name, produces a briefing on that specific matter. It has no subcommand, and it is useful for in-house portfolio review.

*Where on disk are the files?*
Everything is under `~/.claude/plugins/config/claude-for-legal/litigation-legal/`. That directory contains the practice-level profile, `CLAUDE.md`, and a `matters/` folder in which each matter has its own `<slug>/` folder.

*Which file names the client and the counterparty?*
That is `matter.md`, which also records the matter type, the key facts and any overrides.

*Where is the record of what happened and when?*
The file `history.md` is a dated log covering events, decisions, drafts and reviews. Free-form working notes go in `notes.md` instead.

*Where do skill outputs for a matter go?*
A matter folder may have an `outputs/` subfolder for them. The subfolder is optional.

*Can a closed matter still be read?*
It can. Closed matters are kept in the `_archived/` folder inside `matters/`, each under its own slug, where they are readable but not active.